Drug discovery scientists who want ADMET predictions (absorption, distribution, metabolism, excretion, and toxicity) inside Claude have a marketplace plugin aimed at that work. The listing's own tagline reads "State-of-the-art ADMET prediction models for drug discovery." That plugin is Inductive Bio, and its page in the Claude marketplace is claude.com/marketplace/plugins/inductive-bio.